The vendor-agreement-review skill in the commercial-legal plugin of anthropics/claude-for-legal includes a side check that comes before the playbook is applied. Claude is told to treat the company as purchasing-side if the counterparty is a vendor or supplier providing goods or services, and as sales-side if the counterparty is a customer buying the company's product or service. For unclear cases, such as a reseller agreement, partnership or revenue share, Claude is to ask: "Which side is [company] on for this agreement — vendor or customer?"